**Hiding a setting that some models cannot use**

An open-source note-taking plugin has a settings panel where users pick a Claude model and a "thinking depth". The maintainer currently shows the depth menu for every model and preselects the same value each time.

The "default effort" entry in a Claude model's specifications answers both design questions. It gives the default of the effort parameter on the Claude API, the parameter that steers how much adaptive thinking a model does. A model with no value listed does not support the parameter at all.

The panel can therefore follow two rules. When a model has no default effort value, it hides the menu and leaves effort out of the request. When a value exists, it preselects that value: `medium` for Claude Opus 5.6, Claude Sonnet 5.6 and Claude Haiku 5.5, and `high` for Claude Fable 5.2.